**Why does Claude for Manufacturing have a skill for diagnosing breakdowns? Isn't most downtime spent on the repair itself?**

The breakdown-diagnosis skill in Anthropic's Claude for Manufacturing plugin is built on the opposite premise. It concerns MTTR, or mean time to repair, and the skill states that "the largest component of MTTR is usually not the repair, it is working out what is wrong." Every minute the machine stays down, the plant is not producing.

The skill also holds that a technician has five sources of evidence available and time to assemble none of them. It describes that gap as its reason to exist, so its work is to gather the evidence and rank the likely causes for the technician.